Smart Reports MCP, the beta Claude Enterprise feature for asking Claude in a chat about organizational usage, is turned on in two steps. First, an Owner enables it under Organization settings > Organization > Capabilities > Analytics. Then each person who wants to use it enables it under their own Settings > Capabilities. Anthropic's Dec 17, 2026 changelog notes that the organization's usage data can take a few days to show once it is on.